**Q: I just installed the corporate-legal plugin from claude-for-legal. I figured I could skip the long interview and fill in my settings one at a time with the customize command. That works, right?**

No. The `/corporate-legal:customize` skill in Anthropic's anthropics/claude-for-legal repository only adjusts a practice profile that already exists. If the plugin config does not exist, or if it still contains `[PLACEHOLDER]` values, the skill tells Claude to send you to the setup interview with this message:

> You haven't run setup yet. Run `/corporate-legal:cold-start-interview` first — customize is for adjusting a profile you already have.

So the order is fixed: complete `/corporate-legal:cold-start-interview`, which writes the profile, and use `/corporate-legal:customize` afterward for individual changes.